**Decision guide: which toolset, and whose driver?**

The Anthropic Python and TypeScript SDKs each include a browser toolset class and a computer toolset class, both in beta. Two choices come before any code.

*Choice 1: browser or desktop.* If the task lives on webpages, pick the browser toolset: through the browser use tool, Claude can navigate pages, read their content, and interact with them. If the task lives on a desktop, pick the computer toolset: through the computer use tool, Claude gets screenshots and operates the mouse and keyboard. Either route can reach an application that has no programmatic interface.

*Choice 2: where the driver comes from.* The driver is the component that operates the browser or desktop, and you supply it.

| Situation | What to do |
|---|---|
| A provider publishes a driver that suits the task | Use it. This is the recommended starting point, and the agent takes a few lines of code. |
| No provider's driver fits | Write your own with a browser automation library such as Playwright. This is an advanced case. |
| You are writing a browser driver and want one to study | Read the example in the `browser-toolset` directory of the claude-quickstarts repository. |

The claude-quickstarts example comes in both Python and TypeScript and controls Chromium through the Chrome DevTools Protocol (CDP). It is not production code, so treat it as an illustration of how a driver is built and do not deploy it as is.